An answer sent from the session owner's signed-in Claude app is not proof that a human was there, and Anthropic's Compliance API labels it only as `user`. When Anthropic made the decision on a tool permission request, the label is `service`, and when no one replied it is `none`. An unknown answerer yields null. In the transcript from GET `/v1/compliance/apps/sessions/remote/{claude_remote_session_id}/messages`, this label is the `decided_by` field of a Control block whose `subtype` is `permission_response`.